An HTTP 400 response while attaching a Claude Tag Bundle in Slack can mean that the target was a group direct message. Group direct messages do not accept Bundles, and 400 is the status the Claude API gives for such an attempt. The rule comes from the beta Attach Bundle endpoint, whose supported targets are Slack channels and Slack workspaces that are already set up.